**Q: Full list of events a Claude Code mod can hook, with payload shapes. Where?**

Open `claude-code/index.d.ts` inside the mod's `.claude-plugin/types/` directory. It declares every event along with its input and result, every namespace and method of the mods API (the `$` object passed to hooks), and the elements that each surface can draw. To look something up, search the file for the name, such as `'tool.call'`, the event that fires when Claude is about to use a tool.

Claude Code generates this file when it loads a mod from `--plugin-dir` in an interactive session or loads a mod that Claude wrote for you, and its contents reflect the version you're running. A mod is a Claude Code plugin with a hooks module, and mods need v2.1.287 or later.